**Q: Our team of marketers reviews every post before it goes out. I assumed the Typefully integration for Claude only helps one person write, with nothing for group feedback. Correct?**

No. The Typefully integration for Claude supports team collaboration. Among the things its marketplace listing says you can ask Claude to do is this: "Collaborate with your team: add, reply to, and resolve comments on drafts." Those are three separate actions. You could ask Claude to leave a new comment on a draft, to answer a comment that a teammate wrote, or to resolve one that has been dealt with. Typefully is a social media scheduler, and the comments sit on its drafts of tweets, threads, and posts.